**Q: I've edited slide XML for a while and always treated a point and a pixel as the same number of EMUs, 12700. Is that correct?**

No, only the point is 12700. According to the unit conversion table in the pitch-deck skill's PowerPoint XML reference (Pitch Agent plugin, anthropics/financial-services repository), 1 point equals 12700 EMUs, while 1 pixel at 96 DPI equals 9525 EMUs. EMUs are the unit that PowerPoint OOXML uses for positions and sizes.

The difference is large enough to show on a slide. An image 100 pixels wide at 96 DPI converts to 952500 EMUs, whereas 100 points converts to 1270000 EMUs. The pixel figure is tied to 96 DPI. The point figure appears in the reference's line examples, where this element sets a width of 1 point:

```xml
<a:ln w="12700">
```